Blocking every MCP tool in Claude Code takes a single rule, `"mcp__*"`, and blocking all tools takes `"*"`. Both work because the tool name in a `permissions.deny` rule can be a glob pattern. There is an exception for the `EndConversation` tool: while Claude still has at least one other tool available, Claude Code disregards a deny rule aimed at it.

```json
{
  "permissions": {
    "deny": ["*"]
  }
}
```